**Can I unlink a Claude user temporarily during an investigation and switch the link back on afterward?**

There's no switch to flip back. In the beta for signing in with Claude, unlinking a sign-in connection (the lasting link between your OAuth app and a user's Claude account) can't be undone.

Getting linked again requires the user's participation. They have to sign in with Claude and approve offline access, the permission that lets your app keep its access. Even then, the old link isn't revived: that sign-in makes a new connection. So before you unlink as a stopgap, check that you're willing to send the user through sign-in again once the investigation is over.